An astronomer called Idris lets an agent tidy up his analysis scripts. He is happy for it to look up files without interruption, yet he wants a confirmation step before it changes one.

The setting for this is `permission_policy`. Idris defines the agent with `anthropic_beta_bedrock_agent`, the resource for a Managed Agents agent on Amazon Bedrock in the Anthropic Terraform provider, currently in public beta. The `bash`, `edit` and `glob` blocks under `tools.agent_toolset_20260401.configs` each accept an optional `permission_policy`, which controls whether that tool's calls are auto-approved or require confirmation. Because the policy belongs to the individual tool's block, two tools can be treated differently. It is separate from `enabled`, which decides whether the tool is available to Claude at all.

```terraform
tools = [{
  agent_toolset_20260401 = {
    configs = [
      { glob = { permission_policy = { always_allow = {} } } },
      { edit = { permission_policy = { always_ask = {} } } },
    ]
  }
}]
```